`Task<Message>` is what `client.Messages.Create` returns in the Anthropic C# SDK, and `MessageCreateParams` is what it accepts. Awaiting the task produces a `Message`, the deserialized form of the Claude API's response. The SDK follows this rule generally: build a `Params` object, pass it to the corresponding client method, and receive a C# class.

```csharp
using Anthropic;
using Anthropic.Models.Messages;

AnthropicClient client = new();

MessageCreateParams parameters = new()
{
    MaxTokens = 1024,
    Messages = [new UserMessageParam { Content = "Hello, Claude" }],
    Model = Model.ClaudeOpus5_6,
};

var message = await client.Messages.Create(parameters);
```